# Worksheet: inputs for a cost forecast of a Claude API research agent

Finance has asked what a nightly research agent will cost. Four Claude Platform features belong on the worksheet, and each row names the page that supplies the missing facts.

| Line | What to fill in | Where to find it |
| --- | --- | --- |
| Effort level | The cost-quality tradeoff of the level chosen, and how it interacts with thinking | `https://platform.claude.com/docs/en/build-with-claude/effort.md` |
| Prompt caching | Pricing benefits, cache durations and what invalidates the cache | `https://platform.claude.com/docs/en/build-with-claude/prompt-caching.md` |
| Fast mode | Its pricing and which tokens that pricing applies to | `https://platform.claude.com/docs/en/build-with-claude/fast-mode.md` |
| Task budget | What the budget counts and what happens when it runs out | `https://platform.claude.com/docs/en/build-with-claude/task-budgets.md` |

**Effort.** A run need not stay at one level, because there are two ways to change effort in the middle of a conversation.

**Caching.** If jobs start in parallel, read the caching page's guidance on concurrent-request timing. The same page covers pre-warming and what it rejects, along with implementation examples.

**Fast mode.** State which kind of speed the agent needs. The documentation separates output tokens per second from time to first token when it says what fast mode speeds up. Record its interaction with caching and its fallback pattern as well.

**Task budget.** With this feature the model sees the budget and paces itself against it. Include the line only if the agent's model is supported and the team will send the required beta header.